Claude API ramp limits, the caps on how fast an organization's token usage on a model can grow, treat prompt caching the way cache-aware ITPM (input tokens per minute) does. Tokens read from the cache, reported as `cache_read_input_tokens`, are left out of the count. Uncached input tokens, reported as `input_tokens`, do count toward a ramp limit, and so do tokens written to the cache, reported as `cache_creation_input_tokens`.